Beatriz, an Owner on an Enterprise plan, wants everyone's Claude Code cloud sessions to query the company's analytics API. Her first idea is to add the key as a line in the shared environment's variables.

Secrets don't belong there, because members' sessions read a shared environment's variables. A network secret fits the job: the key is stored outside the session's VM, and Anthropic's agent proxy adds it to requests for the hosts she lists.

Beatriz opens the shared, Anthropic-hosted environment for editing on the **Cloud environments** page in admin settings, selects the **Network secrets** row, then **Add secret**. She enters the API's host, such as `api.example.com`, under **Allowed websites**, pastes the key as the header's **Value**, and selects **Add**. She uses a narrowly scoped key, since sessions can read it if the API repeats it in a response.